A systems administrator at a public agency has started rebuilding, from old emails, a spreadsheet of every server that Claude may reach. He needs it to test servers ahead of the Claude Desktop change that stops Claude's commands in chats and tasks from connecting to servers with only older encryption.

Claude for Government already holds this list of allowed hosts. In the admin portal, he goes to **Settings > Config > Sessions and access > Allowed network hosts**. **Allowed network hosts** can differ by organization and directory group, so a single view may not show every host in use. He checks the listed servers from his users' network, along with the servers that plugins' command-line tools connect to. For a wildcard entry such as `*.example.com`, he checks the servers that users have Claude connect to. The deadline is January 4, 2027.